**The Google Cloud sign-in row of `/status` in Claude Code**

The **Google Cloud sign-in** row of `/status` in Claude Code confirms that the terminal's redirect URI is registered for in-app Workforce Identity sign-in (**Vertex AI** with **Workforce Identity** on the Enterprise Admin Console's **Connection** page). The check is done once sign-in from Claude Code is on. One developer with Claude Code 2.1.345 or later runs `/login` and signs in at the identity provider, after which the row shows `signed in`.